**Piping the server API key into the admin CLI**

An address, a name and a credential are the inputs for a new environment on a self-hosted Claude Managed Agents server. The credential is the server API key, which you echo from `ANTHROPIC_API_KEY` into a pipe and pair with `-key-file -`. The name, for example `my-env`, follows `-name`. The address that workers will use follows `-base-url`. Pick a machine with a route to that address, since the tool contacts the server there as well. All three inputs go to `cma-server-admin bootstrap`:

```bash
echo "$ANTHROPIC_API_KEY" | ./cma-server-admin bootstrap -base-url http://127.0.0.1:8400 -name my-env -key-file -
```